An architect works on an API and its client library, which live in separate repositories, and wants to review both in one Claude Code session. For the `diff` mod, a session has the repository it started in plus those of folders added with `/add-dir` or `--add-dir`. A folder the session can already reach does not count as added.

If he instead starts in a parent folder that is no repository, the session also has the repositories below it: those where Claude edited files, then any right inside the folder, unless that folder is his home folder.

With more than one repository, the `/diff` pane shows a tab for each at its top, or a menu where there are too many. A click switches repository, and so do the left and right arrows while the pane has the keyboard.